A release engineer at a logistics firm wants to control when third-party code on the customer portal changes. Her teammate would rather pick up small updates automatically. They need to know what choices Zoom's shared browsing script gives them.

The Zoom Cobrowse SDK version is set with semantic versioning at the end of the CDN URL that loads it:

```
https://us01-zcb.zoom.us/static/resource/sdk/${ZOOM_SDK_KEY}/js/2.13.2
```

The get-started guide in the Zoom plugin for Claude describes two forms. A fixed version, `js/2.13.2`, uses exactly version 2.13.2, which is what the release engineer wants. The latest-patch form, `js/2.13.x`, uses the latest version that is `>=2.13.0 and <2.14.0`, which suits her teammate and never moves to 2.14.0.

Switching between them means editing that last path segment. The guide gives 2.13.2 as the current version as of February 2026.